Workflow recording is a feature of the classic side panel in Claude in Chrome, the Google Chrome extension on paid Claude plans. You record yourself carrying out the steps of a task, and Claude learns to repeat them. The feature is useful for repetitive browser tasks that follow the same pattern each time. It is limited to the classic side panel, which is the previous version of the panel: when the side panel runs as a Claude Cowork session, recording isn't available.